"Can we lower my access in the experiments area so I stop breaking things?" asks the CTO of a fishing-forecast app. She is an organization admin on Claude Platform, and the area she means is a workspace, one of the divisions that separate an organization's projects, environments or teams.

The request can't be met from inside the workspace. An organization admin is automatically Workspace Admin in every workspace. For as long as she holds the organization admin role, that workspace role is fixed, and she can't be removed from any workspace either.

To get narrower access, her organization role has to change first, for example to developer. Organization developers are added to each workspace manually and can be assigned a role such as Workspace Developer or Workspace User. The demotion also ends her access to every workspace where no role was manually assigned to her.